A configuration file at a language-learning app company holds the environment ID for each Slack channel where Claude works. After an infrastructure cleanup, two channel updates fail, one with `404` and one with `400`. Both Claude Tag API errors (beta, Claude Enterprise organizations only) point at the same setting, `settings.environment_id`.

The `404` has the code `environment_not_found`:

```text
settings.environment_id: names no environment the organization can use
```

The setting names no environment or runner pool that the organization can use there. Despite the status, the value to correct is that setting, not the ID in the request's path.

The `400` has the code `environment_archived`:

```text
settings.environment_id: the environment is archived
```

Here the setting names an archived environment, so the developer should name an active one.